A spend figure of `"0"` in the Anthropic Terraform provider's spend-limit report can mean that the spend reading is temporarily unavailable. A figure such as `"12050.5"` is also valid: up to three decimal places of fractional minor units may appear, since metered usage is not rounded to whole cents. The figure is a non-negative decimal string in the minor unit of `currency`, cents for USD, and covers what the member has spent so far in the current period. Its name is `period_to_date_spend`, found under `items` in the public beta provider's `anthropic_beta_effective_spend_limits` data source.

```hcl
data "anthropic_beta_effective_spend_limits" "report" {}

output "zero_readings" {
  value = [for row in data.anthropic_beta_effective_spend_limits.report.items : row if row.period_to_date_spend == "0"]
}
```